A grant-proposal drafting tool sometimes loses a long reply halfway. Its recovery code sent the partial text back as the final assistant message so that Claude would pick up mid-sentence.

Sending partial assistant text that way is a prefill. Claude 4.6 and later models and Claude Mythos Preview answer a prefill on the last assistant turn with a 400 error. On those models the continuation moves to the user message, which includes the final text of the interrupted response:

```text
Your previous response was interrupted and ended with `[previous_response]`. Continue from where you left off.
```

The tool substitutes the closing text of the cut-off draft for `[previous_response]`.

A simpler path applies in some cases. When the continuation is part of error handling or incomplete-response handling, and starting over carries no user-experience penalty, the developer should retry the request. A draft generated overnight with nobody watching fits that description.